**When Claude Desktop asks a user to sign in again after a configuration fetch**

Whether a rejected token interrupts a Claude Desktop user depends on timing and on what the sign-in is used for. During a background refresh, the running configuration stays in place; the user sees a sign-in request only when one sign-in covers both configuration and inference, because the session then counts as ended. Otherwise the app silently tries again at its next check. That is the handling of a background `401` from the bootstrap server. The general rule for `401` and `403` is to drop the cached token and show a sign-in prompt.